When part of a protocol template has no bearing on a given clinical trial, the instruction is to keep that section in the protocol and mark it as not applicable, rather than drop it. Every section is carried over, and the original ordering is preserved. This guidance appears under the heading "How To Use This Template" in the clinical trial protocol template of the clinical-trial-protocol skill in Anthropic's anthropics/healthcare repository.